# The base URL as a required value in the Claude Java SDK

In v2 of the Claude API Java SDK, an `HttpRequest` could exist without a base URL. The release for API version `2026-10-21` closes that possibility at several points.

The first is `build()`. This statement used to return a request whose `baseUrl()` was `null`, and it now throws an `IllegalStateException`:

```java
HttpRequest request = HttpRequest.builder()
    .method(HttpMethod.GET)
    .build();
```

Inserting `.baseUrl("https://api.anthropic.com")` ahead of `.build()` repairs it. The second point is the builder's setters: `baseUrl(Optional<String>)` has been removed, and `null` is no longer a valid argument to `baseUrl(String)`. The consequence for readers of a request is that the getter, which still returns a `String`, never yields `null`.

The reach of this rule is narrow. Every request that the SDK assembles already had a base URL, so the code at risk is code that builds an `HttpRequest` itself. A test of an interceptor, the hook that handles a request before it is sent, is a typical case.

Two backend classes also change how they expose their URL. `getBaseUrl()` is gone from `AnthropicBackend` and from `FoundryBackend`, and `baseUrl()` takes its place on both. On `AnthropicBackend` this is a rename, since the value is unchanged. On `FoundryBackend`, `baseUrl()` reports the URL that requests go to. That URL comes from the base URL you set or is built from the resource, and in either case it ends in `/anthropic`.